**Drafting `autoMode.environment` entries in Claude Code**

Claude Code can draft your `autoMode.environment` entries by drawing on the project and recent sessions, leaving you to review the result and save it to user settings. The command is `/auto-mode-setup`. Users on an Enterprise plan or with a Claude Console API key need v2.1.283 or later. For Pro, Max, Ultra and Team plans the minimum is v2.1.228, which rises to v2.1.233 on native Windows.